**Get Organization Webhook Endpoint**

Get Organization Webhook Endpoint is an operation in the Claude API's beta organization Webhooks API. It retrieves one organization webhook endpoint by its ID. The request uses the `GET` method, and the ID takes the place of `{webhook_endpoint_id}` in the path:

```
GET /v1/organizations/webhooks/{webhook_endpoint_id}
```

It differs from the list operation, `GET /v1/organizations/webhooks`, which carries no ID and lists the organization's webhook endpoints.